**Passing everything typed after a skill command into the skill**

Sometimes a Claude Code skill needs the whole text that follows its command, not one piece of it. With `/my-skill "hello world" second`, for instance, the goal is the complete argument string exactly as it was typed. The placeholder for this is `$ARGUMENTS`, written in the skill's `SKILL.md` body wherever the text belongs. If you see `ARGUMENTS: <value>` appended to a skill's content, no placeholder received an argument and Claude Code added the arguments itself.